"Start a new project" was added to the "Add to project" menu in Claude Desktop v1.26832.0, released on 2026-08-06. Choosing the option opens the create-project dialog. The same version gave the Esc key a new job in the chat composer, where pressing it became a way to end voice mode.